Deciding what to connect is left to the user, and so is disconnecting, which can be done anytime. Belvo's Claude marketplace listing puts it as "You're in control: you decide what to connect and can disconnect anytime." Getting started involves adding a connector in Claude and linking a first source of financial data, a process that the listing says takes minutes. These terms describe Belvo MCP, the connector through which Claude uses a person's own financial information.